**Q: Headline results from the Clay case study?**

Anthropic's case study on Clay, an AI-powered sales outreach platform for RevOps and growth teams, reported three results from using Claude. The first was hundreds of hours saved through automated data collection. The second was improved performance in generating copy and creative messaging, and the third was increased user satisfaction and engagement. The hours figure is the only one of the three given as a quantity, and it is approximate. The other two are stated without numbers. Claude 3 Haiku is the model that the case study singles out as a top choice among Clay's customers.